Halfway through a chat, a hotel guest checks in, and the concierge bot should start offering room service and spa bookings. The bot runs on Claude Fable 5.1, and its developer handles the moment by swapping in a new system prompt and a longer tool list.

That swap has two costs. The Claude API's prefix check passes a thinking block only while the system prompt, tool list and earlier messages before it are unchanged, so the check fails, which might or might not return a 400 error. Changing the system prompt mid-session also invalidates the prompt cache from the changed point onward.

To change instructions or tools, the bot should leave the `system` and `tools` parameters as they were and send a mid-conversation system message instead. The update then enters the conversation at check-in time, and the turns before it stay untouched.